Claude Enterprise customers were the audience for a public beta that Anthropic announced on October 21, 2026, and turning it on is a step that admins take in the admin console. The beta was the version of Claude Security that keeps scanning as a team's code changes instead of waiting for someone to start a scan.